A travel booking service has a Java unit test that checks the code adding a tracing header to each Claude call. That code is an interceptor, which handles a request before it is sent. The test assembles a bare request with no address. After an upgrade to the Claude Java SDK release for API version `2026-10-21`, the test crashes during setup, while real calls keep working.

The cause is a new requirement on `HttpRequest`. With no base URL set, `build()` throws an `IllegalStateException`. In v2, the same code produced a request whose `baseUrl()` was `null`.

```java
// Throws IllegalStateException in the new release
HttpRequest request = HttpRequest.builder()
    .method(HttpMethod.GET)
    .build();
```

Requests created by the SDK already carried a base URL, so only hand-built ones are affected. Adding `.baseUrl("https://api.anthropic.com")` before `.build()` repairs the test.